A system reminder, the context message Claude Code inserts into a conversation, takes one of two forms in a logged API request. It can appear inside a user message, wrapped in this tag:

```
<system-reminder>
```

On some models it shows up instead as a separate message whose role is `system`. Which form a log contains depends on the model in use.